At a university library, a systems developer is about to add a new tool to a Claude Tag group. One older tool in that group is no longer available to the organization, and he worries that he must drop it before his change can go through.

He can keep it. Anthropic's beta organization API for Claude Tag changes the Plugins in a Bundle through Update Bundle Plugins:

```
POST /v1/organizations/claude_tag/bundles/{bundle_id}/plugins
```

The availability rule covers additions: each Plugin that the update adds must be available to the organization. A Plugin that the Bundle already holds can always be kept.

Because the `plugin_ids` field replaces the whole list, he includes the older Plugin's identifier in it alongside the others. The Plugin whose availability he has to confirm is the new one.